# Timeline: One Contract in the renewal-tracker Register

This timeline follows the sample Acme SaaS Inc. entry that illustrates the renewal-tracker skill in the commercial-legal plugin of Anthropic's claude-for-legal repository. The skill maintains a renewal register and warns about cancel-by deadlines before notice windows close, either on request or on a schedule.

**At review.** The renewal terms are extracted once, and the saas-msa-review skill can hand them off. The entry lives in `~/.claude/plugins/config/claude-for-legal/commercial-legal/renewal-register.yaml`, a config-directory file that plugin updates leave intact.

**2025-06-15.** The agreement is signed. It auto-renews annually, requires 60 days' notice by email, and has a term ending 2026-06-15.

**Before 2026-04-16.** As the deadline nears, the skill's output recommends pinging the business owner, recorded as jane@company.com. Because the renewal price is "then-current list (uncapped)", the contract is also one to flag so that the team gains leverage while the window is open.

**2026-04-16.** This date is both `cancel_by_effective`, the last business day for effective notice, and `send_by_effective`, the date by which notice must be sent. The second equals the first minus `transit_buffer_days`, which is 0 in this entry. The skill says to alert off the send date, noting that a 60-day window with a certified-mail requirement is really about 55 days.

**If no notice was given.** The contract renews, and the skill has Claude present this prompt:

> This contract auto-renewed on [date]. Update the register: new `current_term_end` is [date + renewal period], new `cancel_by_effective` is [computed], new `send_by_effective` is [computed]. Confirm?

**After year one.** `initial_term_end` remains at 2026-06-15 for the record. Cancel-by dates come from `current_term_end`, the only term date that still produces a correct deadline.